# Status line log entries that need action and entries that can clear by themselves

The status line in Claude Desktop on third-party (3P) is a line of organization text that an installed program prints above the message box. Claude Desktop records problems with it in `main.log` under the name of its configuration key, `sessionStatusLine`. Some of those entries call for a change by the administrator, and others can describe a passing condition.

Configuration entries belong to the first group. Both `Failed to parse managed config` and `was not applied` mean that the app refused the key as a whole, and the `Failed to parse` form explains the fault so that it can be corrected. The message `sessionStatusLine.platformOverrides ignored` points at the app itself: versions earlier than 4.16336.0 log it, and the remedy is to update Claude Desktop on that device.

Two runtime entries belong to the second group. The first, `was stopped after 10 seconds`, reports that the program reached its time limit. The second, `runs without the session's cost`, concerns the usage ledger, which is the local record of cost estimates that Claude Desktop keeps. When the app can't read the ledger, it still runs the program, but the input has no `cost` field, and the log entry gives the reason for the failed read.

Claude Desktop has no timer for the status line. It runs the program again at set moments, including the end of a turn and the app regaining focus. These moments provide the test for both runtime entries. If the line returns after a timeout, or `cost` returns after a ledger failure, once a later turn ends or the app regains focus, there is nothing to fix.